**For my compaction test, can I swap in whatever Claude model is handy for some of the calls? I only care that no error comes back.**

Stick to one model that runs the prefix check, and use it at every step: the conversation, the compaction request and the follow-up. The prefix check is what compares returned thinking blocks with the conversation that produced them.

The reason is that a model unable to read a thinking block discards it without raising an error. The absence of an error would then tell you nothing about whether the kept thinking survived. Claude Fable 5.1 was the first model to check sent-back thinking against the conversation, and it works for this test:

```python
MODEL = "claude-fable-5-1"
```

Pass that constant to each Python SDK call. Compaction is in beta and needs the `compact-2026-09-04` header.